**Q: Am I right that the Softr connector only lets Claude give advice, and I'd still have to click through Softr myself to build anything?**

No. The Softr connector for Claude gives Claude direct access to your Softr workspace, so Claude does the building there itself instead of describing steps for you to follow. Softr, an AI app builder, says in its Claude marketplace listing that this lets you "go from an idea to a working, published app in a single conversation." What Claude may do in a given workspace depends on the access level you pick when connecting, and it publishes live when you ask it to.